**Get Plugin and List Plugins**

Get Plugin and List Plugins are two read endpoints in the Claude platform's beta organization Plugins API:

```
GET /v1/organizations/plugins/{plugin_id}
GET /v1/organizations/plugins
```

The first retrieves a single Plugin by its ID. The second returns the Plugins created under the organization, newest first. That list covers two places: the organization's own plugin marketplaces and the personal plugin marketplaces of its members.